Choosing between the two AI Fluency courses in Claude Academy's Claude for K-12 collection comes down to the educator's goal, since the 4D Framework underlies each of them. Someone who wants to run AI fluency training for coworkers should take "AI Fluency for pK-12 Train the Trainer." If the goal is instead to build one's own practical fluency with AI, the matching course is "AI Fluency for pK–12 educators."